**Why Helm objects to the number of replicas**

Helm reports a conflict during an upgrade of self-hosted Claude Managed Agents on Kubernetes if it wasn't the last thing to set how many replicas there are. The conflict names the field `.spec.replicas`. Check whether any additional field appears alongside it. Provided that the replica field stands alone, you can rerun exactly what you ran before, this time including `--force-conflicts`.